The `session.status_idle` event is where Claude Managed Agents tells your application about a refused turn. Because a refusal (a safety classifier's decline) ends the turn and leaves the session idle, the idle event is the one that carries the news. Its refusal signals are `stop_reason.type` and `stop_details.type`, and `refusal` in either one is enough. Sessions that use async tools have one complication: later idle events can repeat a refusal that was already reported.